A design agency's developer adds an experimental image-naming plugin to the shared catalog. She wants colleagues to opt in, so she has been telling each of them to switch it off until they need it.

Claude Code handles this with `defaultEnabled`, a boolean on the plugin's entry in `marketplace.json`, the file that defines a plugin marketplace. It defaults to `true` and decides whether the plugin starts enabled when the user hasn't set it in `enabledPlugins`, the setting that holds a user's own choice.

```json
{
  "name": "image-namer",
  "source": "./plugins/image-namer",
  "defaultEnabled": false
}
```

The plugin now starts disabled for anyone who has made no choice about it. She doesn't have to edit the plugin's own `plugin.json` manifest, even if that file sets `defaultEnabled` to `true`, because for this field the entry's value takes precedence.